An application on Amazon Bedrock may need a different endpoint in order to reach Claude Sonnet 5.6. The first step is to confirm that the features it depends on, token counting for example, are supported after the move. The change of endpoint applies when the application calls `bedrock-mantle` and Claude Sonnet 5.6 is missing from that endpoint's supported models. In that case, the calls go to `bedrock-runtime`.